Every Monday, Priya reinstalls the Claude Code plugins she uses for her mobile app work, just in case their authors shipped fixes. A plugin is a package that adds skills, agents, hooks, and MCP servers to Claude Code, and it is installed from a marketplace.

Her weekly ritual is unnecessary for any marketplace that has auto-update turned on. After a session starts, Claude Code refreshes those marketplaces and updates the on-disk copies of the plugins she installed from them. The condition is per marketplace, so she should check each one on the **Marketplaces** tab in `/plugin`; `claude-plugins-official` has it on by default, while third-party marketplaces have it off by default. The updated files load in a running session once she runs `/reload-plugins`, and otherwise by the next time she starts Claude Code.